**Reference card: Managed Agents event types and what a TypeScript client does with each**

Every object that comes out of `for await (const event of stream)` has a `type` string, where `stream` is the SSE stream returned by `await client.beta.sessions.events.stream(session.id)` in the Anthropic TypeScript SDK's beta namespace. A `switch` on `event.type` sends each event of a Claude Managed Agents session to its handler.

| `event.type` | Fields to read | Client action |
|---|---|---|
| `agent.message` | `event.content` | Walk the blocks and output `block.text` where `block.type === "text"`. |
| `agent.custom_tool_use` | `event.name`, `event.input`, `event.evaluated_permission` | Let `evaluated_permission` decide whether the tool is run. |
| `agent.tool_use` | `event.evaluated_permission`, `event.id` | On `"ask"`, supply a decision. |
| `agent.mcp_tool_use` | `event.evaluated_permission`, `event.id` | On `"ask"`, supply a decision. |
| `session.status_idle` | `event.stop_reason.type` | Keep streaming on `requires_action`, and exit on any other value. |
| `session.status_terminated` | none needed | Exit the loop. |

**Custom tools.** A custom tool is one declared on the agent with `type: "custom"` and executed on the client's side. Its event gives the tool's name and arguments, but the event's arrival alone is not permission to execute it.

**The `"ask"` value.** A call marked `"ask"` is paused until the client decides. Two configurations produce it: the `always_ask` permission policy, and the `auto` policy when it reached no determination for that call. An agent configured with `auto` therefore still needs a handler for paused calls, which replies with a `user.tool_confirmation` event.

**Idle status.** An idle session has not necessarily finished its turn. With `requires_action`, the next move belongs to the client, and the stream must stay open to show what follows.